**Q: Each antibody shows up twice in the Binder Gauntlet back-test table. So that's two independent data points per antibody?**

No. The back-tests page of Anthropic's Binder Gauntlet skill says the two orientations of one antibody are not independent observations. They exist because the screen takes one chain per binder, so each antibody's variable region (Fv) was made single-chain twice: once as heavy variable domain, a (Gly₄Ser)₃ linker, then light variable domain, and once in the reverse order. These constructs were made for the back-tests page. None is a marketed format, and no linker is resolved in any of the deposited structures.